After a workload moves to a different Claude workspace, some resources from the previous workspace are out of its reach, because certain resources are workspace-scoped. This matters when separating zero data retention (ZDR) traffic by workspace on the Claude API, Claude Platform on AWS, or Claude Models on Google Cloud (Anthropic managed). If one workload handles both ZDR-eligible and ineligible customers, it picks a workspace per request, and the input to that choice is your eligibility results.